**Managed Agents and adaptive thinking by platform**

Managed Agents runs with adaptive thinking always on, and that pairing is offered on the Claude API, Claude Platform on AWS and Claude Models on Google Cloud (Anthropic managed). Three other platforms do not name Managed Agents among the APIs for adaptive thinking: Claude Models on Google Cloud (Google managed), Microsoft Foundry (hosted on Anthropic) and Microsoft Foundry (hosted on Azure). There, the feature, in which Claude decides per request whether to think and how much, comes through the Messages API alone.